Once a month, a beekeeping co-op's scanner drops a hive survey onto a shared drive as `report.pdf`. A volunteer who writes Ruby wants that file sent up so Claude can later be asked about it.

The Claude Files API handles this through `client.files.upload` in the Anthropic Ruby SDK. The script loads Ruby's `pathname` library first, points a `Pathname` at the file, and wraps it in `Anthropic::FilePart` along with the PDF content type:

```ruby
require "pathname"

file = client.files.upload(
  file: Anthropic::FilePart.new(Pathname("report.pdf"), content_type: "application/pdf")
)
```

Dropping the `Pathname` would break the job, since a plain `String` is sent as the file's contents and never opened as a path. The returned `file.id` is the value that a later `client.messages.create` request uses as `file_id`. With SDK 1.64.0 or later, the upload needs no beta header.